**Content list for a PDF request to Claude on Amazon Bedrock**

The content list of a user message about a PDF holds two blocks when calling Claude on Amazon Bedrock: a document block that carries the file and a text block that carries the instruction. In this Python example, `add_user_message` is the Claude Academy course's helper for adding a user message to `messages`, and `file_bytes` is the PDF read as binary data:

```python
add_user_message(
    messages,
    [
        {"document": {"format": "pdf", "name": "earth", "source": {"bytes": file_bytes}}},
        {"text": "Summarize this document in one sentence"},
    ],
)
```